One parser covers every Claude Managed Agents (beta) webhook, because all payloads share a shape. What happened is given in `data.type`, for example `session.status_idled`, and the affected resource is in `data.id`, for example an ID like `sesn_...`. The same `data` object carries `organization_id` and `workspace_id`. Outside it, the identifier of the event itself is the top-level `id` (such as `whe_...`), the moment it occurred is `created_at`, and the top-level `type` is the string `"event"`.